**I added Sign in with Claude and the token response has no refresh token. What did I miss?**

Two settings are needed, one in the app's configuration and one in the request. First, open your app's **Permissions** tab and turn on **Offline access**. Second, add `offline_access` to `scope` in Step 1, where you start the authorization request. Starting from `"openid email"`, for example:

```python
"scope": "openid email offline_access",
```

Expect a visible change for users: the approval page now asks them to let your app keep this access without signing in again. The refresh token you get lets your app obtain a new ID token without returning the user to Claude. Sign in with Claude is in beta, so its parameters and behavior can change.